**How do I set a Claude entry point when I use the MCP Apps SDK?**

*I register my tools through the MCP Apps SDK and never write the `tools/list` JSON by hand. Where does the entry point setting go?*

It goes in the `_meta` object that you pass to `registerAppTool()`. A global entry point is the mark that lets Claude list your remote connector's MCP App on the Artifacts page, and the SDK takes the same `_meta` that would appear in `tools/list`:

```json
{
  "ui": { "resourceUri": "ui://example/home" },
  "openai/ui": { "entrypoints": [{ "type": "global" }] }
}
```

Include both parts. The `openai/ui` key with its `entrypoints` list marks the tool, and Claude also needs `ui.resourceUri`, which points to the app's `ui://` resource.